**Grepped for 'file store' and got nothing. Good or bad?**

Possibly bad: the server may not have started, so read its logs. Every self-hosted Claude Managed Agents server tests the file store behind its Files API (in preview) at startup. View the result like this:

```bash
# Kubernetes
kubectl -n cma-server logs -l anthropic.com/role=server --tail=-1 | grep 'file store'
# Docker Compose
docker compose logs cma-server | grep 'file store'
```

A ready store logs `the file store works: the server wrote, read and deleted an object`. A broken one logs `the file store failed its check`, and the `error` field on that same line names the cause. Silence isn't a pass.